Which papers bear on a proposed project, how much competition it faces, and what advantage the researcher holds are questions that Anthropic's bio-research plugin has Claude answer in writing. The answer lists 3-5 key papers that inform or relate to the work, rates competition as low/medium/high, and states the user's edge. In the Intuition Pumps skill's Problem Ideation Document this entry is called Literature Context.